Two founders of a language-practice startup disagree. Hana wants the spoken tutor to start talking as early as possible. Leo wants it to sound natural and assumes that this means accepting a longer pause. Their prototype sends Claude's replies to ElevenLabs text-to-speech one sentence at a time.

The Claude Cookbook's ElevenLabs voice assistant notebook points to an option that serves both goals, the ElevenLabs WebSocket API. It takes streaming text from Claude and maintains context across the chunks, which gives natural prosody (rhythm, stress and intonation). It also returns audio chunks as soon as they are ready. The notebook presents this approach as achieving the lowest possible latency with the best audio quality.

That makes it the choice over sentence-by-sentence synthesis, which is fast but sounds disconnected. The founders can try it in the Cookbook's Python script `stream_voice_assistant_websocket.py`.